Mei tags her agency's stored client logins with small labels such as owner, environment and campaign. Her script rebuilds the entire label set each time one value changes, for fear of wiping the others.

The workaround isn't needed. The `metadata` parameter of Update a Credential, the Claude API beta endpoint `POST /v1/vaults/{vault_id}/credentials/{credential_id}`, is a patch applied to a vault credential's existing metadata. Setting a key to a string upserts it, which means the key is added if it is new and overwritten if it exists. Setting a key to `null` deletes it. Keys left out of the request are preserved.

```json
{
  "metadata": {
    "environment": "production",
    "campaign": null
  }
}
```

This request sets `environment`, removes `campaign`, and leaves `owner` as it was. To remove a label, Mei has to send it as `null`, since omitting it keeps it.